**Sharing /interview-findings with teammates**

`/interview-findings` is an example of a custom skill that a researcher saves from an interview synthesis task in Claude Cowork. It carries that researcher's taxonomy and quote format. Sharing it with teammates passes those rules on, so every researcher on the team clusters observations the same way. PMs then see a consistent findings doc regardless of who ran the study.